An accountant at a small publisher has uploaded a year of royalty spreadsheets and wants an agent to read them during its work without being able to alter them.

In Claude Managed Agents, an uploaded file reaches a session (one running agent instance with its own sandbox) by being mounted. She adds one entry per file to the session's `resources[]`, giving the type `file`, the ID of the uploaded file and a mount path:

```
resources: [
  {type: "file", file_id: "<file id>", mount_path: "<path>"}
]
```

The file lands under `/mnt/session/uploads/` and is read-only, so the agent can read the spreadsheet there but cannot overwrite it. One session accepts at most 500 files. If she keeps a separate sheet for each of 700 authors, they will not all fit in a single session.